**Q: My understanding is that if I want to pipe Zoom meeting audio straight into my own AI pipeline I should record raw, and if I only want Zoom's finished files later I should use cloud recording. Do I have that right?**

Yes, that matches the rule in the Zoom plugin's `meeting-sdk/linux` skill (anthropics/knowledge-work-plugins). Raw recording is its choice when the bot must own the media itself, as PCM audio and YUV video, or must feed an AI pipeline directly. Cloud recording plus webhooks is its choice when the requirement is Zoom-managed assets after the meeting, namely MP4, M4A and transcript files. For the cloud route, the skill says to chain `zoom-webhooks` to retrieve the recordings after the meeting ends.